Sofia, a new program officer, has two problems on the same morning. She keeps running out of her allotted use before it resets, and the app on her laptop isn't working properly. She is about to put both in one email and isn't sure whom to address.

For people using Claude Desktop connected to Claude for Government, these go to two different contacts. Questions about access or allowance go to the organization's owner. Questions about the Claude Desktop app go to the IT help desk.

So Sofia asks her organization's owner about her allowance, and she opens a ticket with her IT help desk about the app. The help desk may ask for a diagnostic report, made from the **Help** menu under **Troubleshooting**, which she reviews before attaching.